**Missing messages in a session open in two places**

Messages can vanish from a Claude Code conversation that is still running in a terminal on an SSH host while also being continued in Claude Desktop, since both use one session file. The warning `This session may be open somewhere else` appears if Claude Desktop notices another process on the host, and its absence proves nothing, because detection can miss. Before using `/resume` (Claude Desktop 6.28899.6 or later, Amazon Bedrock, Linux or macOS hosts), close the session in its terminal with `/exit`.